**Brevity against completeness: how to grade it**

Someone running a Claude-powered summarizer wants short outputs that still cover everything important. Marking each output pass or fail would erase how the two goals trade against each other across cases. Reporting a graded value preserves that picture, and anyone who needs a yes-or-no line afterwards can apply a threshold to the stored values. For a criterion that is really a tradeoff, the preferred eval grade is therefore a continuous measure.